**Is there an API call to give one team its own Claude Code managed settings?**

We have engineers sorted into RBAC Groups and I'd like to set a Claude Code policy for just one of them from a script.

**Answer:** Yes. Send `POST /v1/organizations/claude_code/managed_settings/rbac_groups/{rbac_group_id}` on the Claude API. The operation is named Set RBAC Group Claude Code Managed Settings, and one call covers both cases: it creates settings for a group that has none, and it replaces the settings of a group that already has them. The endpoint is part of the Claude Code Managed Settings API, which is in beta and limited to Claude Enterprise organizations, so include the header `anthropic-beta: ce-claude-code-managed-settings-2026-10-06` on the request.